**A few people on my team use Claude all day and run out by mid-month, while others barely touch their allowance. Does Claude Enterprise have anything for that?**

Pooled budgets address that pattern. A pooled budget in Claude is one monthly amount shared by a whole group on an Enterprise account. Anthropic says this makes people who use Claude heavily less likely to hit an individual limit early in the month while other members of the group leave budget unspent. The claim is "less likely," which is not a guarantee: a heavy user still has a personal limit, and still stops when that limit runs out or when every pooled budget open to them is used up.